Sales reps wait for account briefings before their calls, and a developer has written a one-line proposal: turn on the paid speed option in the Claude API. The finance lead asks whether the extra spend is necessary.

That option is fast mode, set with the `speed` field on a request. It runs the same model and buys speed with dollars. Measure it on the team's own briefings, and count its cost against the cost limit.

The report should also show what the changes that add no cost achieve on their own. Fewer output tokens move the same latency term. An output shape in the prompt cuts narration, and a lower effort level makes the model spend fewer tokens, trading some capability. Both need the eval, the briefing quality test set, as much as fast mode does. Put seconds, quality and cost for each version side by side.